**Q: One-shot vs multi-shot for Claude prompts: difference?**

The difference is how many examples you include and what they are meant to accomplish. An example here is a sample input paired with the output you want from Claude. One-shot prompting includes a single example, which establishes the pattern for Claude to follow. Multi-shot prompting includes multiple examples so that different scenarios are covered. In a tweet sentiment prompt, a one-shot version might show only "Great game tonight!" labeled "Positive". A multi-shot version could add "Oh yeah, I really needed a flight delay tonight! Excellent!" labeled "Negative", which covers sarcasm as a second scenario.